"Try the new look" is an option in Claude's account menu that turns on the new look, the beta layout rolling out gradually to Free, Pro, Max and Ultra plans on the web and in Claude Desktop. Select it if it appears; if it doesn't, there is nothing to turn on. The same menu, opened by clicking your initials or name in the lower left corner, shows "Back to the old look" when you already have the new look.